**Reference: the tools in the HyperFrames by HeyGen connector**

The Claude marketplace lists a connector named HyperFrames by HeyGen, which is for video editing with Claude and for building captions, hooks and motion effects. HeyGen's listing says that users bring their footage and let agents cut and trim it, then add transitions, animated titles, hooks and motion effects.

The connector provides nine tools to Claude. Their names are easier to remember when sorted by how they begin.

Five tools share the prefix `video_edits_`:

- `video_edits_open_panel`
- `video_edits_wait`
- `video_edits_apply`
- `video_edits_list`
- `video_edits_auto`

Two more begin with `video_` but continue differently:

- `video_comments_read`
- `video_share_page`

The remaining two have no `video_` prefix:

- `compose`
- `get_project_status`

Seven of the nine names therefore start with `video_`, and `compose` is the only name made of a single word. All of them are written in lowercase, with underscores between words.

This grouping is only a memory aid based on spelling. HeyGen's listing presents the tools as one flat list, which opens with `video_edits_open_panel` and ends with `video_edits_auto`. In that order, `video_edits_auto` stands apart from the other four `video_edits_` tools, which occupy the first four positions. Between them come `video_comments_read`, `video_share_page`, `compose` and `get_project_status`.